**Workbook Statistics and Selection Pane in Excel**

Workbook Statistics and Selection Pane are two built-in Excel tools that show what makes a workbook heavy before you use Claude for M365 on it. Workbook Statistics, found under Review, gives counts of cells, formulas, and objects. Selection Pane, reached through Home, Find & Select, helps you find hidden shapes and pictures. Both are worth a look because very large ranges, many shapes, or heavy formulas can slow the app while Claude works inside it.